A locksmith franchise's developer wrote a helper that connects to the job-queue server, collects its tools, closes the connection and returns. The worker starts afterward, when the connection is already gone.

In Claude Managed Agents (beta), a self-hosted worker serving wrapped Model Context Protocol (MCP) tools keeps one MCP session open for its whole life. In Python, run `EnvironmentWorker` (from `anthropic.lib.environments`) inside the block that holds the session:

```python
async with (
    streamable_http_client(MCP_SERVER_URL) as (read, write, _),
    ClientSession(read, write) as mcp_session,
    AsyncAnthropic(auth_token=environment_key) as client,
):
    await mcp_session.initialize()
    listed = await mcp_session.list_tools()
    mcp_tools = [async_mcp_tool(tool, mcp_session) for tool in listed.tools]
    await EnvironmentWorker(
        client,
        environment_id=environment_id,
        environment_key=environment_key,
        workdir="/workspace",
        tools=lambda env: [*beta_agent_toolset_20260401(env), *mcp_tools],
    ).run()
```

Besides the client, the worker takes `environment_id`, `environment_key`, `workdir` and `tools`. The working directory, `/workspace` here, must exist before startup.